`principal` is one of the nested objects in the example `APIKey` response from Retrieve API Key, the Anthropic Admin API endpoint at `GET /v1/organizations/api_keys/{api_key_id}` that requires an Admin API key. In that example it has a `type` of `user_actor` and a `user_id`. Its member names differ from those of `created_by`, which uses `id` and `type`.

```json
"principal": {
  "type": "user_actor",
  "user_id": "user_01WxYzAbCdEfGhJkMnPqRsTu"
}
```